**We sell phones and also service plans. What would the retail and telecom examples in Claude for commerce each show us?**

Retail fits the phones. Its storefront runs search, comparison, plans, cart, checkout, and memory on the blueprint's built-in components. Its merchant portal shows the daily digest, staged restocks and listing fixes, and the analysis delegate (the optional read-only query runner) over a SQL view. Telecom fits the service plans. Customers there get account context and a plan matrix, and merchants get plan mix and price moves that state the lines affected. Both examples in the open-source Claude for commerce blueprint run over fictional data.